**Narrowing the usage view to one project's key**

*Hi! We have several workspaces and a pile of API keys, and I only want the numbers for one key on one model. How do I filter the Claude Console's usage view down to that?*

The Usage page (platform.claude.com/usage) has four selections:

1. Select a Workspace, or choose "All Workspaces".
2. Select a model, or choose "All Models".
3. Choose a month, or narrow to a specific month/day.
4. Select an API key, or view data for all keys.

The chart and the statistics update to match what you picked. In your case, choose the relevant Workspace, the model, the period, and then the key. Viewing the page takes the Developer, Billing, or Admin role.